A part-time bookkeeper for a dental supply distributor hears that the assistant her employer uses treats every accounting tool equally. She worries this means it will post entries to any linked system without checking first. It does not. The connector neutrality rule in Anthropic's small-business plugin for Claude, found in `shared/connector-neutrality.md`, makes connectors in the same category peers, so that no ledger is ranked above another. It also lists what it does not change, and approval gates are on that list. An approval gate is the pause in which a skill waits for the owner's consent before acting. The rule says "neutral does not mean permissive" and that every write still needs the owner's yes. This matches the plugin's README, which states that nothing sends, posts or gets paid without the owner's say-so.